Text is the format that worker logs come in when nothing is configured on the `ant` CLI worker for self-hosted Claude Managed Agents (beta). That default, the value `text`, can be replaced with `json` when the logs are headed for structured ingestion. The choice is made on the worker's command line through the `--log-format` flag.